**Where `always_ask` appears in an archived session's agent**

A permission policy of type `always_ask` shows up in the example JSON returned when a Claude Managed Agents session is archived with the beta endpoint `POST /v1/sessions/{session_id}/archive`. It is nested as `default_config.permission_policy`, next to `enabled: true`. The same object carries a `configs` array alongside `default_config`. That object is the only item in the example agent's `tools` list, and its `type` is `agent_toolset_20260401`.